**Aren't a Claude Tag Bundle's instructions merged into the Slack channel's settings? I read what applies in the channel and they're missing.**

They are never shown there. A Bundle's instructions don't appear in the settings of a Slack channel or workspace, and that holds even for the read that reports what applies in a channel. Look for them on the Bundle object. Channel and workspace instructions also differ in the values they accept. Take text with no visible character, such as a few spaces: for a channel or workspace it clears the instructions, while for a Bundle it returns `400`. Keep that in mind if one helper function writes both kinds through the Claude Tag API (beta, Claude Enterprise organizations only).